Several turns of dialogue with `global.anthropic.claude-opus-4-6-v1` on Amazon Bedrock's `bedrock-runtime` endpoint can be summarized with one call from Python. Use the last major Anthropic SDK version before API version `2026-10-21`, since Claude models numbered 4.6 or lower don't support that API version on Bedrock.

```python
from anthropic import AnthropicBedrock

history = [
    {"role": "user", "content": "Name the screens for a travel app."},
    {"role": "assistant", "content": "Search, Itinerary, and Profile."},
    {"role": "user", "content": "Now outline the Search screen."},
]
client = AnthropicBedrock(aws_region="us-west-2")
response = client.beta.messages.create(
    model="global.anthropic.claude-opus-4-6-v1",
    max_tokens=16000,
    betas=["compact-2026-09-04"],
    messages=history,
    compaction={"type": "summarize"},
)
```

The result exposes `response.stop_reason`. The beta at work is compaction on demand, `compact-2026-09-04`.